# Timeline: when an IP allowlist change takes effect

Enabling IP allowlisting, a beta feature that denies covered requests from addresses outside an organization's list, doesn't produce all its effects at once. The stages below follow a Claude Platform organization and note where Claude Enterprise differs.

**While editing.** An admin opens the Claude Console's Security page at platform.claude.com/settings/security and turns on the **IP allowlist** toggle. They click **Add entry**, type addresses or ranges separated by commas, and press Enter. Traffic is unaffected at this stage, because nothing changes before the save.

**At the save.** The admin clicks **Save** and confirms. Only now is the change submitted.

**The first 15 minutes.** A change can take this long to apply. A request that succeeds two minutes after the save therefore doesn't show that its address is on the list.

**Once the change has applied.** Applications connecting from an omitted address get 403 `permission_error` responses. Each one points to an address to examine and, if it's yours, to add. That addition is another change with the same delay of up to 15 minutes.

**Possibly later, in Claude Enterprise.** Three things can lag past the 15-minute figure: connections that were already open, the Office add-ins, and Remote Tools. An Enterprise organization verifies its list by asking users on every network to confirm that Claude still opens for them.

**The following days.** Jobs scheduled daily or weekly reveal a missing address only when they next run. Continue watching applications for 403 `permission_error` responses until those jobs have run under the new list.